# How to review a drift analysis before anything is shared

These steps apply to a document built from the drift-analysis template of the `portfolio-rebalance-review` skill in Claude for Financial Advisors, Anthropic's plugin for Claude Cowork.

1. **Read the footer for scope.** It states one of two things. Either the pass was analysis only, per advisor request, so the model mapping, the draft rebalance plan and the rationale memo were not run, or the model mapping and the rationale memo follow.

2. **Check what the figures are measured against.** In the Flags section, "Reference on file" takes one of two forms. The first gives the date on which the IPS (investment policy statement) was last reviewed, set against the firm's cadence. The second says that no IPS or stated risk tolerance is on file and that the figures are against the named reference only.

3. **Look for doubts about the numbers.** "Open data-quality items", also under Flags, collects the valuation, timing or reconciliation concerns that a reviewer should know before relying on the figures. An entry of "none identified" means the pass listed none.

4. **Read any performance comparison as history.** If the document compares the current allocation with the proposed one, it shows how the proposed allocation would have behaved over a period that has already happened. It makes no claim about how that allocation will behave.

5. **Route excerpts through `/compliance`.** The footer labels the document "For internal use" and instructs: "Run client-facing excerpts through /compliance before sharing."